**How to give a member the first Premium seat on a Claude Team plan**

On a Claude Team plan, Premium is the seat type that adds higher usage limits to everything in Standard. If the organization has never bought a Premium seat, "Premium" is missing from the Tier dropdown in Organization settings > Members, because that dropdown lists only seat types the plan already owns. The job has two parts: buy one Premium seat, then assign it.

**Part 1: buy the seat.** This requires an Owner or Primary Owner, the only roles that can purchase seats.

1. Go to Organization settings > Organization and access.
2. Under "Total seats," click "Manage."
3. In the "Seat breakdown" modal, click "Add or change seats."
4. Click the "+" next to Premium.
5. Click "Next" and review the purchase details and billing impact.
6. Check the confirmation box.
7. Click "Confirm & purchase."

The new seat is prorated to the billing cycle and charged immediately.

**Part 2: assign it.** Admins and above can do this part.

1. Go to Organization settings > Members.
2. Find the member who is on a Standard seat.
3. Open the dropdown under Tier.
4. Select "Premium."

For later upgrades, skip Part 1 whenever a Premium seat is free, because moving someone from Standard to Premium is a reassignment and needs no new purchase. When every Premium seat is taken, selecting "Premium" brings up a prompt to buy an additional one. A Standard-to-Premium upgrade is prorated by billing cycle, and the price difference is charged right away.